Suppose a project enables a plugin in its shared `.claude/settings.json` and you want it off in the Claude Code VS Code extension. Type `/plugins` and flip the toggle on the plugin's row in the **Plugins** tab, as for any plugin, and the extension poses a question first. To edit that shared file, choose **Disable for everyone**. To affect nobody but yourself, choose **Disable for me**.